A travel agency's nightly Java job needs a smoke test: ask Claude one easy question and confirm that an answer comes back before processing itineraries. A basic message request in the Anthropic Java SDK does this in two steps. `MessageCreateParams` describes the request (model id, token limit, user message), and `client.messages().create(params)` sends it and returns a `Message`.

```java
import com.anthropic.client.AnthropicClient;
import com.anthropic.client.okhttp.AnthropicOkHttpClient;
import com.anthropic.models.messages.MessageCreateParams;
import com.anthropic.models.messages.Message;

AnthropicClient client = AnthropicOkHttpClient.fromEnv();

MessageCreateParams params = MessageCreateParams.builder()
    .model("claude-opus-5-6")
    .maxTokens(16000L)
    .addUserMessage("What is the capital of France?")
    .build();

Message response = client.messages().create(params);
```

Both request and response types come from `com.anthropic.models.messages`. A second `MessageCreateParams` exists in `com.anthropic.models.beta.messages`; that one belongs with `client.beta().messages()`.